While drafting an on-call guide for a Ruby dispatch tool used by a plumbing company, an engineer needs to know which Claude API failures the client library tries again by itself.

The Anthropic Ruby SDK retries these by default, up to two times (three attempts in all):

- connection errors
- timeouts
- 408 Request Timeout
- 409 Conflict
- 429 Too Many Requests
- 5xx server errors

The guide should also record one exception. When a response includes an `x-should-retry` header, whose value is `true` or `false`, the SDK obeys that header instead of the status code. A 5xx response marked `x-should-retry: false` is therefore not retried, although its status is on the list. The number of retries is set with the `max_retries` option.